**Hyphen or underscore in a Claude Code `SKILL.md`?**

If you are unsure how to join the words of a multi-word setting in the YAML frontmatter of a Claude Code skill, use lowercase letters and hyphens, as in `allowed-tools` or `disable-model-invocation`. That convention covers every field but one. The field that gives Claude extra context about when to invoke the skill, such as trigger phrases or example requests, takes underscores and is spelled `when_to_use`.